Suppose a change to a Claude API workload, measured by itself against the current setup, shortens the wait on the metric being optimized. Or suppose the change is a limit and quality holds under it, with the count of tasks it ended and the resulting worst case written down. Either outcome earns the status "kept" in a measured latency search, which weighs many speed changes on an eval. Where the gain is paid for in quality or in money, the kept change carries a further label: it is a trade.